`vault_ids:` expects an array, even when only a single vault is involved. It is a parameter of `client.beta.sessions.create` in the Ruby SDK for Claude Managed Agents (beta), and each element is the ID of a vault, such as `"vlt_01ABC..."`. A vault stores credentials for the MCP server URLs that the session's agent declares. Because the value is a list, a session can attach one vault or several.

```ruby
session = client.beta.sessions.create(
  agent: agent.id,
  environment_id: environment.id,
  async_tools: {type: "enabled"},
  vault_ids: [vault.id]
)
```